The Zoho CRM MCP server listed in the Claude marketplace has three tools for notes and four for users. Its note tools are Create_Notes, Update_Notes and Delete_Notes. Its user tools are Get_Users, Get_User, Update_Users and Update_User, so getting and updating users each have a plural and a singular name.